**Wedia Group and Claude in Three Stages**

Wedia Group provides digital asset management (DAM) solutions, which make companies' images and videos organized and searchable. Anthropic's case study of Wedia describes a starting need, a working integration and a set of plans.

**Stage 1: The need.** Olivier Grenet, CTO and co-founder of Wedia, described the volume involved: "We have clients who produce thousands of images per month, 20,000 to 30,000 images. And we need to allow everyone to access and promote them." He identified finding the image as the real issue. Wedia was looking for a way to create accurate, detailed metadata (descriptive information about each image) automatically and at scale, with support for several languages because its clients are global.

**Stage 2: The integration.** Wedia built Claude into its DAM platform to analyze and describe clients' images. The system also handles legacy image libraries, the older collections that need to be ingested. By the case study's account, ingestion that previously required 6 months of manual work could be finished in 2 weeks.

**Stage 3: The plans.** Wedia saw Claude as a key enabler of its product roadmap, with a focus on creative professionals. The company said it planned to extend Claude's role in three directions:

- generating social media content;
- providing AI-assisted tools for creative collaboration;
- developing search interfaces that are more intuitive and conversational.

These three items were stated as plans, unlike the metadata and ingestion features already in use. Their stated aim was to free creatives to concentrate on higher-value tasks.